Recovery from `registration_pending`, the Claude Plugins API error for stored files whose skills were not fully registered with claude.ai, is a second upload of the same files. It goes ahead even when the response has `x-should-retry: false` and even while the first version's content scan is still `processing`. If it succeeds, continue with the version in its response. The repeat runs registration again and also stores one more identical version, normally served at once, so members can lose the plugin through content scanning.